`401` and `403` mark different problems in the Claude Tag API, a beta for Claude Enterprise organizations only. `401` means the `x-api-key` header is absent or holds a key that the API doesn't recognize; send an Enterprise Admin API key in that header. A `403` that includes an error code is an access error. Its cause is the kind of key, the key's scopes, or a change that your organization can't make, and the code's entry among the access errors says which.